**`tool_use_id` points at the paused event**

`tool_use_id` is the field of a `user.tool_confirmation` event that identifies which call is being answered in Claude Managed Agents (beta `managed-agents-2026-04-01`). Its value is the `id` of the paused `agent.tool_use`, `agent.mcp_tool_use` or `agent.custom_tool_use` event.

```json
{"type": "user.tool_confirmation", "tool_use_id": "sevt_abc123", "result": "deny"}
```

The name does not change when the paused call belongs to a custom tool. The similar-looking `custom_tool_use_id` is a field of a different event, `user.custom_tool_result`, which returns a custom tool's output.